`description`, one of the required fields of a user-defined tool in the Claude API, works best when it names the situations that call for the tool. Claude reads this text to decide when to use the tool, so a sentence such as "Call this when the user asks about current prices or recent events" gives it a trigger condition, not just a summary of the function. The effect is measurable on recent Claude Opus models. They reach for tools more conservatively, and trigger conditions raise their should-call rate, which is how often the tool gets called when it should be.